Validating a tool's arguments with JSON Schema compositions such as `oneOf` or `anyOf` was not possible in the Model Context Protocol (MCP) while argument schemas were limited to `type`, `properties` and `required`. The TypeScript SDK reference implementation of SEP-2106, a Final MCP proposal created on 2026-01-06, lifts the limit on the field that holds this schema, `inputSchema`: any extra JSON Schema property is accepted there. One constraint stays, which is that the root still declares `type: "object"`. A pre-SEP client might be unable to validate a schema that uses the added keywords.